Cursor was the example of blind retries cited in SEP-1303, the Model Context Protocol (MCP) proposal created 2025-08-05. As reported there, Cursor typically sent dates in 2024 when the user had specified only a day and month, or a relative date. It then repeated the same `tools/call` request 3 times and got no information about why the call failed, because the validation error had been returned as a Protocol Error that the model could not see.